# How to lay out a small Zoom Scribe proxy

These steps follow the Samples Validation reference in the Scribe skill of the Zoom plugin, a partner-built Claude plugin. The reference draws them from Zoom's official scribe-quickstart sample.

**1. Put a Node/Express server in front of Scribe.** A proxy is a server of your own that takes requests from your client and makes the Zoom calls. The quickstart confirms that a Node/Express proxy is a valid way to implement Scribe.

**2. Name the credentials and centralize the token.** The quickstart calls its credentials `ZOOM_API_KEY` and `ZOOM_API_SECRET`. The validation finds it practical to keep a single `generateJWT()` helper and to inject the bearer token on each request.

**3. Handle fast mode as an upload.** Scribe has a fast mode and a batch mode. The docs illustrate fast mode with JSON examples, but your server can still proxy it as multipart upload handling. For a small fast-mode demo, `multer` memory storage is enough; the reference makes that claim only for a small demo.

**4. Add helper routes for batch mode.** The validation says the batch helpers are naturally expressed as these five routes:

```
POST /batch/jobs
GET /batch/jobs
GET /batch/jobs/:jobId
GET /batch/jobs/:jobId/files
DELETE /batch/jobs/:jobId
```

Two of the routes act on the collection at `/batch/jobs`. The other three take a `:jobId` parameter and address a single job or its files.